Nadia administers systems for a corporate legal team. The general counsel asks her what Claude will be able to reach once the Claude for Legal plugins from Anthropic are linked to company tools, and what accounts she must supply.

The links are MCP connectors. A connector lets Claude read from the user's data and, where scoped, write to it, and the plugins' skills and commands use them. Two connectors serve all plugins. Slack lets Claude read channels, search, and send messages and canvases in the team's workspace. Google Drive lets it read docs, sheets and slides and fetch by link from the user's account.

Connectors marked "customer subscription", such as Ironclad or Everlaw, need the customer's own account and API key. Nadia configures those in each plugin's `.mcp.json` file or via `claude mcp` in Claude Code.